**`RoleRetrieveResponse` and `RoleListResponse` (Claude Compliance API)**

`RoleRetrieveResponse` and `RoleListResponse` are the two response objects defined in the Roles reference of the Claude Compliance API. Both are of type object, and both carry the same description: "Role information for compliance responses." The reference presents the first under the heading Role Retrieve Response and the second under the heading Role List Response.